**Production-only errors**

A production-only error is a failure that appears after deployment in an application that works in development. Automated debugging with Claude targets this kind of bug. The Claude with Amazon Bedrock course illustrates it with a simple chatbot that answered questions and generated spreadsheets of fake data during local testing. Once the same code was deployed to AWS Amplify, spreadsheet generation failed silently: the request went through, but no data appeared.